Migration to AWS, a plugin in the Claude plugin marketplace, may generate a folder named `.migration` while it works. That folder contains comparison data and migration execution data. Its listing on claude.com gives the user two options for the folder: delete it upon completion, or use its contents to migrate to Amazon Web Services (AWS).